**One user, one afternoon, several session records. Why?**

*An engineer worked in Claude Code all afternoon, yet `GET /v1/compliance/apps/sessions/local` shows several sessions for her. Also, can I parse the `clls_` ID to group them?*

Several records are normal. In the Compliance API for Claude Enterprise organizations, a local session is a conversation that runs on the user's machine, and each one maps to a single client session ID. A new record begins whenever the user opens a new conversation in the client or clears its context, so one afternoon of work can easily produce many.

Don't parse the `id`. A value such as `clls_01HxKpLmNoPqRsTuVwXyZaBc` should be stored and compared as an opaque string, since its format might change without notice. To group one person's sessions, use the `user.id` field on each session object.